The ci-weather report, a newsroom-style CI status update that an agent posts to a public channel at Anthropic, did not arrive in its readable form at once. The Continuous Integration team needed to iterate on the format several times. In his August 18, 2026 article, Sachin Malhotra said Claude can one-shot a skill that generates a status report, meaning produce it in a single attempt, but that what makes the report readable is team-specific taste. "It's human communication, not plumbing," he wrote.